**How Claude for Legal describes both companies and law firms**

A company and a law firm can fill in the same five basic fields when setting up Anthropic's Claude for Legal plugins. For industry, a company says what it does, while a firm lists its primary practice areas. Asked what the organization sells or delivers, a firm may write "N/A, law firm". Size can be stated as employees, lawyers or another relevant headcount. Together with the practice setting and the organization's name, these fields open the Company Profile template, `references/company-profile-template.md`.